A platform engineer is writing a runbook for the on-call team and wants one entry for every kind of failed-run error that a paused agent deployment can report in Terraform.

In the Anthropic Terraform provider, the `anthropic_beta_deployment` resource keeps the failed run's error in `paused_reason.error.error`, which has 14 read-only error types:

- `agent_archived_error`
- `environment_archived_error`
- `environment_not_found_error`
- `file_not_found_error`
- `mcp_egress_blocked_error`
- `memory_store_archived_error`
- `organization_disabled_error`
- `self_hosted_resources_unsupported_error`
- `session_resource_not_found_error`
- `skill_not_found_error`
- `unknown_error`
- `vault_archived_error`
- `vault_not_found_error`
- `workspace_archived_error`

Five names end in `_archived_error` and five in `_not_found_error`, which gives her two natural groups. The remaining four, including `unknown_error`, get entries of their own. Since the provider is in public beta and may have breaking changes, she dates the runbook.